**Moving from Messages to Managed Agents: do I need a new way to get the workspace?**

*Our Python helper grabs the workspace ID from Messages API responses. We're adopting Claude Managed Agents and I expected to rewrite it from scratch.*

You can keep the approach. The accessors that read `anthropic-workspace-id` on a Messages response work on other Claude API endpoints as well, and the Claude Managed Agents APIs are among them. In Python, that means getting the raw response and reading the header as before:

```python
workspace_id = response.headers.get("anthropic-workspace-id")
```

The most useful moment to do this is session creation. The header on the response that creates a session tells you which workspace that session belongs to, so save the `wrkspc_` value then.